Sending frames at the rate the SDK proposes is the cure for choppy raw video in the Zoom Meeting SDK for Windows. Wrong frame timing is the cause named by the send-raw-data guide of the Zoom plugin in anthropics/knowledge-work-plugins. An application learns the suggested frames per second through the virtual camera callback `onPropertyChange` and can store it for its send loop:

```cpp
target_fps_ = suggest.frame;
```

Here `suggest` is the `VideoSourceCapability` value passed into that callback.